Three times now, a developer has rewritten the instructions on left-handed conversions for her Claude-powered knitting pattern translator. Each version looks right to her, the outputs look right too, and that group of eval cases still fails. She is opening the prompt to start a fourth attempt.

The hill-climbing workflow for Claude apps (`/claude-api hillclimb`) gives a specific threshold: when one failure bucket resists three rounds of content that looks correct, re-read that bucket's rubric before writing round four. The rubric is the grading criteria the eval applies to those cases. It may be subtly wrong for this feature, or its canonical answer may be stale, and more content cannot fix either.

If the reading turns up an error and she changes the rubric, every variant needs re-grading, the shift gets quantified, and she decides whether the earlier rounds still stand.